# What the Claude Code npm package puts on disk

The npm package `@anthropic-ai/claude-code` is a delivery mechanism for a native executable. It installs the same binary that the standalone installer provides. npm fetches that binary through an optional dependency specific to the platform, for example `@anthropic-ai/claude-code-darwin-arm64`, and a postinstall step then links it into place. Once installed, the `claude` binary runs without invoking Node.

This packaging explains two requirements. The machine must be one of the supported npm platforms (`darwin-arm64`, `darwin-x64`, `linux-x64`, `linux-arm64`, `linux-x64-musl`, `linux-arm64-musl`, `win32-x64` or `win32-arm64`), and the package manager must permit optional dependencies, since the binary arrives as one.

Upgrading uses the install command with the `@latest` tag:

```bash
npm install -g @anthropic-ai/claude-code@latest
```

The more familiar `npm update -g` is a poor substitute. It honors the semver range recorded by the original install and may leave you short of the newest release.

An upgrade with `npm install -g` happens in place, and the previous binary is deleted. That matters because a running Claude Code session does not load its executable once at startup and then forget it. The session keeps reading parts of the file from disk while it works, and it crashes if the file becomes unreadable. Linux shells report the crash as a `Bus error`.

When several machines share the storage that holds the installation, an in-place upgrade from one machine removes the file that sessions on the others still depend on. In that setting, each new version belongs in its own directory beside the old ones, with users moved over to it.